Support agents at a concert ticketing company can correct a mistyped order number in a customer's earlier message, and the edited history then goes back to Claude Haiku 5.5. The developer wrapped the Messages API call in a handler for 400 errors and treats the absence of one as proof that the edit did no harm.

That test is incomplete. The history includes thinking blocks, which hold the model's reasoning, and each one goes through a prefix check: the `system` prompt, the `tools`, and all messages sent before the block must be unchanged. Editing an old message fails this check. On Claude Haiku 5.5, a failed prefix check might return a 400 error, or it might not, so the code has to identify and handle both outcomes.

Keeping the conversation append-only avoids this edit altogether: the corrected order number is sent as a new user message.